**Q: I want to approve a teammate's spend increase up to $500. Do I send `"amount": 500`?**

That value has both the wrong type and the wrong unit. In the Claude API's beta Approve Spend Limit Increase Request endpoint (`POST /v1/organizations/spend_limit_increase_requests/{spend_limit_increase_request_id}/approve`), `amount` is a string holding a non-negative integer in the minor unit of the currency. For USD the minor unit is cents, so $500.00 is written as:

```json
{"amount": "50000"}
```

The string "500" would mean $5.00. Because the value is an integer string, leave out the decimal point: write "50000", not "500.00". Also keep in mind that `amount` is the member's new per-user spend limit, not an increment added to the old one.